**Idle compaction in Claude Code**

Idle compaction is Claude Code's name for compacting a conversation that you have left inactive. Compaction means replacing the conversation history with a structured summary. Idle compaction is a second occasion for it, in addition to the familiar one in which Claude Code compacts automatically because the conversation is approaching the auto-compact window, the fill level at which the automatic pass normally runs.